Counting the visible rows in a hillclimb eval report yields the same numbers as the `% (n/N)` figure shown for them. If a tag filter narrows the list of cases, the percentage and counts describe exactly the cases that remain, and a split filter behaves the same way. This consistency comes from when and where the aggregates are derived: the renderer computes each one at render time from the per-example data stored in `examples[].results` in the hillclimb state schema (v2).